When reviewing a Claude Messages API call that lists Agent Skills in `container`, look at `tools` next. A request with Skills and nothing to execute them is missing a prerequisite, since these folders of instructions, scripts, and resources work only through one particular tool. That tool is the code execution tool. The Python arguments below show both required pieces together:

```python
container={"skills": [{"type": "anthropic", "skill_id": "pdf", "version": "latest"}]},
tools=[{"type": "code_execution_20250825", "name": "code_execution"}],
```